The Claude Tag API (beta, Claude Enterprise organizations only) has five requests for a Bundle's credentials, each under `https://api.anthropic.com/v1/organizations/claude_tag/bundles/{bundle_id}`. `POST /credentials` adds a credential and returns it. `GET /credentials` returns the Bundle's credentials as a paginated list, while `GET /credentials/{credential_id}` returns a single one. `POST /credentials/{credential_id}` updates a credential and returns it. `DELETE /credentials/{credential_id}` deletes a credential and returns its ID in `bundle_credential_id`.